A QA engineer working through an agent tutorial about an unfamiliar codebase learns that it contains a deliberately stale document. He wants to inspect the input files himself and see what was planted.

All fixture data for the Claude Managed Agents cookbooks, in the `managed_agents` directory of anthropics/claude-cookbooks, lives under `example_data/`. It holds two kinds of material. The applied cookbooks, such as `data_analyst_agent.ipynb`, keep their input CSVs and supporting assets there. The guided tutorials read their planted-trap fixtures from there too.

The engineer's notebook is `CMA_explore_unfamiliar_codebase.ipynb`, a guided tutorial on grounding in an unfamiliar codebase with a planted stale-doc trap. To find his way among the files, he opens `example_data/OVERVIEW.md`, which gives the directory map.